A contractor maintains a reporting script for three clients who each run a Claude-based parking-permit assistant. The script calls two older Admin API endpoints, `GET /v1/organizations/usage_report/messages` and `GET /v1/organizations/cost_report`, and it works fully for only one client.

Availability of these legacy reports follows the platform. The client with a Claude Console organization has the usage report and the cost report. The client on Claude Models on Google Cloud (Anthropic managed) has only `usage_report/messages`; no legacy cost report exists there. The client on Claude Platform on AWS has neither.

All three platforms offer the beta Usage and Cost Analytics endpoints, `GET /v1/organizations/analytics/usage` and `GET /v1/organizations/analytics/cost`, each with its own credentials. The contractor can move the script to those for dates on or after 2026-01-01 and within the last 456 days.